Getting a freshly stored connect token into use on Docker Compose means launching another tunnel client for the Claude Enterprise MCP tunnel, since a client reads its token at startup. The tunnel needs to be under its tunnel client limit, and the same shell is used for every step. From the deployment directory, run:

```bash
OLD=$(docker compose ps -aq tunnel-client)
docker compose up -d --no-deps --no-recreate --scale tunnel-client=2 tunnel-client
NEW=$(docker compose ps -aq tunnel-client | grep -v "$OLD")
```

The option that brings the service to two clients is `--scale tunnel-client=2`.